Answers grounded in peer-reviewed research that a user can verify are what one Claude marketplace listing says it delivers. That listing belongs to Scite, which carries the tagline "Evidence-based answers grounded in research." The Scite page is at claude.com/marketplace/plugins/scite and offers an "Add to Claude" option for adding it to Claude.